Plan mode in Claude Code puts a permission prompt in front of certain Claude in Chrome browser calls. It asks before Claude records a GIF or opens a new tab. A `tabs_context_mcp` call also prompts when it sets `createIfEmpty`, and a `browser_batch` call prompts when it includes any of these actions. There is one exception for GIF recording and new tabs: in an interactive CLI session, if bypass permissions mode is available and feature-flag fetching is off, those calls run without a prompt.